An intern with a stack of documents about a retailer has started copying every line of its financial statements into a spreadsheet. He asks his mentor whether the opening research stage really needs that much detail.

Under Task 1 (Company Research) of the initiating-coverage skill in Anthropic's anthropics/financial-services GitHub repository, it does not. The task takes only high-level financial metrics, "from 10-K prose, not detailed extraction".

The rest of its checklist covers the company's founding date, headquarters and employee count; revenue size and growth trajectory, if available; product portfolio and pricing; and customer segments and case studies. It also covers management backgrounds and track records, the competitive landscape and market share, industry trends and growth drivers, and regulatory considerations. The intern can set the spreadsheet aside and work through those items.